`SDKERR_MEETING_NOT_SHARE_SENDER` (21) is returned by the Zoom Windows Meeting SDK when the current user is not the presenter. Related sharing and view codes appear in the Zoom plugin's troubleshooting guide. `SDKERR_MEETING_YOU_HAVE_NO_SHARE` (22) means that there is no sharing, and `SDKERR_NO_SHARE_DATA` (29) that there is no raw data from sharing. `SDKERR_MEETING_VIEWTYPE_PARAMETER_IS_WRONG` (23) flags incorrect `ViewType` parameters. `SDKERR_MEETING_ANNOTATION_IS_OFF` (24) says that annotation is disabled, and `SDKERR_SHARE_CANNOT_SUBSCRIBE_MYSELF` (30) says that a user cannot subscribe to their own stream.